**Decision guide: three ways to get Claude's reply in a voice assistant**

The Claude Cookbook's ElevenLabs voice assistant notebook tries several ways of fetching a `claude-haiku-5-5` reply with the Anthropic Python SDK before ElevenLabs text-to-speech (TTS) speaks it. In the code below, `anthropic_client` is an `anthropic.Anthropic` client and `transcription.text` is the user's transcribed speech.

**Option A: `messages.create`, with no streaming.** The call returns the finished message, and you pull out the words by joining the text blocks: `"".join(b.text for b in message.content if b.type == "text")`. The sample run waited 1.03 seconds for the whole reply.

**Option B: `messages.stream`.** Prefer this over option A for voice, since the first tokens show up much earlier and the user perceives less delay. The sample run saw its first token at 0.71 seconds, about 31% below the non-streamed time. Open the stream as a context manager, loop over `text_stream`, and append each piece to assemble the full reply:

```python
claude_full_response = ""
with anthropic_client.messages.stream(
    model="claude-haiku-5-5",
    max_tokens=1000,
    output_config={"effort": "low"},
    messages=[{"role": "user", "content": transcription.text}],
) as stream:
    for text in stream.text_stream:
        claude_full_response += text
```

**Option C: stream Claude into TTS one sentence at a time.** Accumulate the pieces from `stream.text_stream` in a buffer, find sentence ends with `re.compile(r"[.!?]+")`, and pass every finished sentence to ElevenLabs TTS right away. This reduces latency further, but it costs audio quality. Each sentence is synthesized on its own, with no context about what follows, so the speech sounds disconnected and unnatural. Rhythm, stress and intonation do not carry smoothly from one sentence to the next.